A recruiter closing a finalist can have Claude Cowork prepare three items in one short workflow: a message to the candidate, completed offer fields, and an HTML presentation to share on screen during the offer call. Together these form the offer package. Claude Academy teaches the workflow to HR teams, with a listed time of 10 minutes, under the title "Offer process."